**New York to Paris: two tools, two sets of limits**

To plan this trip, a Claude API agent needs a flight lookup that always has an origin, destination and departure date, and a hotel lookup that always has a city and check-in date. Party size is optional, up to six travelers or four guests. Pass both definitions to one `client.messages.create` call in the Python SDK and mark each with `"strict": True`, which guarantees conforming inputs when the stop reason is `tool_use`.

```python
tools=[
    {
        "name": "search_hotels",
        "strict": True,
        "input_schema": {
            "type": "object",
            "properties": {
                "city": {"type": "string"},
                "check_in": {"type": "string", "format": "date"},
                "guests": {"type": "integer", "enum": [1, 2, 3, 4]},
            },
            "required": ["city", "check_in"],
            "additionalProperties": False,
        },
    },
    {
        "name": "search_flights",
        "strict": True,
        "input_schema": {
            "type": "object",
            "properties": {
                "origin": {"type": "string"},
                "destination": {"type": "string"},
                "departure_date": {"type": "string", "format": "date"},
                "travelers": {"type": "integer", "enum": [1, 2, 3, 4, 5, 6]},
            },
            "required": ["origin", "destination", "departure_date"],
            "additionalProperties": False,
        },
    },
]
```